**Questions about SDK helpers and structured outputs**

These answers concern Claude API requests to Claude Opus 5.6 and Claude Sonnet 5.6 that use structured outputs, meaning JSON outputs (`output_config.format`) or strict tool use (`strict: true`), in the Python and TypeScript SDKs.

*What does `messages.parse()` do with a bad response?* The method validates a response against your schema. Truncated JSON makes it raise an error, while empty `content` leaves `parsed_output` null. It looks at the first `text` block, which is why `messages.create()` is the call to use when server tools are involved.

*How much `max_tokens` should I allow?* About twice the output that you expect. For a reply of around 2,000 tokens, set roughly 4,000, because unreturned output can still count toward the limit.

*Why does my stream go quiet?* Structured outputs stream in bigger pieces, and a long pause can leave 30 seconds between pings. An idle timeout needs room for that gap.

*Does updating the SDK stop incomplete tool calls from running?* Only in part. A stream helper's final message can end with a `tool_use` block whose input is incomplete, and older versions of the Tool Runner (beta) can execute it, so the update matters. Current releases still execute that call if you use `generate_tool_call_response()` (Python) or `generateToolResponse()` (TypeScript), or add the turn through `pushMessages()` or `setMessagesParams()`.

*Can a tool run before the response stops?* Yes. With `run_tools_eagerly` in Python or `runToolsEagerly` in TypeScript, a call that is complete can execute ahead of the stop.